**Five mistaken beliefs about Claude Models on Google Cloud (Anthropic managed)**

Each belief below sounds reasonable about this platform, where Anthropic operates the Claude API behind a Google Cloud project, and each is wrong.

**"Exporting our Anthropic key will get us started."** The SDK clients, currently in beta, disregard `ANTHROPIC_API_KEY` along with `ANTHROPIC_AUTH_TOKEN` and `ANTHROPIC_BASE_URL`. Keys do not exist on this platform, and the Claude Console offers no means of creating one for the organization. Calls are authorized with a Google access token.

**"Our agreements and beta access come along automatically."** Setup produces a separate organization. Where the older organization has a Zero Data Retention arrangement, the new one does not inherit it. A beta restricted to selected organizations has to be granted to the new organization too.

**"Pulling someone's role is a kill switch for their agents."** Managed Agents works here via the Google Cloud SDK client, but it verifies access only at creation of a session or deployment. Work already under way continues after the identity loses access, and must be stopped directly.

**"A 404 on a model will clear up if we grant more IAM roles."** A `not_found_error` with status 404 for a model reports that the organization lacks access to that model. The remedy is to request another model.

**"US-only inference is a matter of picking a US location."** The location setting stays at `global`. US-only inference is chosen request by request with `inference_geo: "us"`, and those requests are priced with a 1.1x multiplier, matching the Claude API.